**Quick check: the Code with Claude session about running Claude Code in Amazon Bedrock is supposed to end with something that works, not just notes. Right?**

Right. According to the description of that 45-minute Code with Claude session, "You'll leave with a working, team-tuned agentic dev environment on Bedrock." Here "dev" is short for development, and Bedrock means Amazon Bedrock, where attendees stand up Claude Code during the session. The "team-tuned" part lines up with the other two activities that the description names: teaching Claude Code your team's conventions with CLAUDE.md, and turning your everyday workflows into reusable agent skills. That outcome is the session description's own promise about what attendees will take away.